Build for the model arriving in three or six months, not the one in front of you: this is Anthropic's own advice, and Yusuke Kaji, General Manager of AI for Business at Rakuten, held the company to it. Speaking in July 2026, he judged that society was still looking for the "model–task fit" for one model, yet said it had "crossed the line and came over to our world." He was referring to Claude Fable 5.